Your code is reading the event stream of a Claude Managed Agents (beta) session, and one of the agent's tool calls is waiting for approval. What should the code do? It answers from that same streaming loop, and the right answer depends on whether someone is watching. With nobody watching, it sends `deny`. Approving every waiting call with `allow` is never acceptable. The setting that lets calls pause this way is the `auto` permission policy, available to Java developers from SDK version 2.63.0 onward.